An advertiser with connected accounts on several of nine platforms (Google Ads, Meta, Microsoft Advertising, LinkedIn, TikTok, Pinterest, Reddit, X and ChatGPT Ads) may want their performance in one report. In Hermoso AI's Hermoso Ads Reporting plugin for Claude, the component that pulls such a report from the user's own accounts through Hermoso is named `ads-report`.